JIDs are the identifiers that Zoom Team Chat uses for users and bots. That definition comes from "JID Formats (Quick Guide)", a reference file in the team-chat skill of the partner-built Zoom plugin for Claude, which is kept in the anthropics/knowledge-work-plugins repository on GitHub. The guide's wording is "JIDs identify users/bots in Team Chat contexts." A JID can therefore refer to a person or to a bot.